**Saving a paste, at the cost of a write credential**

Teams that would rather not paste each approved alert rule by hand have an alternative in Anthropic's oncall-kit, and its limits are strict. Existing rules cannot be changed, removed or silenced. A new rule is created only once that specific rule has been explicitly approved in the channel, using a credential kept separate for the alerting tool, and each write is entered in `lessons.md`. The decision to enable it is noted in both `ONCALL.md` and `STACK.md`'s access posture. The `oncall-setup` skill names this opt-in mode the alert-editor extension.